**Q: Is there a worked example somewhere for pulling raw audio out of a Zoom session in a Windows C++ app? I don't know where to begin.**

Yes. Anthropic's knowledge-work-plugins GitHub repository contains a partner-built Zoom plugin at `partner-built/zoom-plugin`, a Claude plugin for planning, building and debugging Zoom integrations. Its video-sdk skill has a Windows example titled "Raw Audio Capture", at `skills/video-sdk/windows/examples/raw-audio-capture.md`. It gives C++ code for capturing raw PCM (uncompressed) audio from Zoom Video SDK sessions: an `AudioCapture` class, a delegate that feeds it, and FFplay and FFmpeg commands for playing or converting the output file. The example names `VSDK_getRawAudio` as the official sample, found in the zoom/videosdk-windows-rawdata-sample repository on GitHub (https://github.com/zoom/videosdk-windows-rawdata-sample).